**Why Claude Sonnet 5.5 shows 86% where Claude Sonnet 5 showed 83%**

Price, not token behavior, accounts for the higher number. When Anthropic billed the recorded tokens of Claude Sonnet 5.5's 40-request, no-pause triage sessions with cache reads at the launch rate of $0.20 USD per million tokens, the saving was 82%. At October 12, 2026 list prices the same tokens cost $0.51 USD a session against $3.70 USD with all input at the input price, a factor of 7.3. The feature measured is prompt caching at the 5-minute duration.